A couple has just agreed to move ahead on a home loan, and their loan officer, Aisha, wants to add them to the file, correct a detail on one of them, and send a greeting by email without leaving her conversation with Claude. She checks which tools nCino Mortgage LO MCP, the Claude marketplace plugin for the nCino Mortgage pipeline, lists for borrowers. There are five:

```
ncino_mortgage_create_loan_borrower
ncino_mortgage_get_loan_borrower
ncino_mortgage_list_loan_borrowers
ncino_mortgage_update_loan_borrower
ncino_mortgage_send_borrower_welcome_email
```

Going by the names, the create tool matches adding a borrower, the update tool matches her correction, and `ncino_mortgage_send_borrower_welcome_email` matches the greeting. The get and list tools cover looking borrowers up. According to the plugin's listing, every action runs against her existing permissions and is written to the audit trail.